When a customer links a Claude Platform organization to a product built on the Claude API so that the product can bill usage to it, the product may receive details about that customer. Anthropic may share the customer's name, email, and organization name, along with similar information. This sharing falls under the terms for linked billing, which Anthropic opened in beta on November 17, 2026.